**AWS services and Python files behind the re:Invent 2025 agent container**

Four AWS services support the agent's container in Anthropic's archived riv2025-long-horizon-coding-agent-demo: ECR holds the image, CloudWatch Logs receives logs via OTEL/ADOT (AWS Distro for OpenTelemetry), and Secrets Manager and SSM Parameters supply secrets and coordination state. Inside, the architecture diagram in ONBOARDING.md draws `github_integration`, `git_manager.py` and `security.py` under `claude_code.py`, which is reached from `bedrock_entrypoint.py`. All of it is packaged as an ARM64 Docker container and run by the Bedrock AgentCore Runtime.